**Worked example: auditing an eval for a debugging agent**

Suppose a team is building an agent that fixes bugs over long, multi-turn sessions and can escalate a problem to an engineer. The team asks Claude to audit its eval with the `eval-audit-and-sweep` skill from Anthropic's "Picking the Right Model" workshop. The scenario is hypothetical, and the checks come from the skill's `references/audit.md`.

*Finding 1.* Each prompt names the failing test and the file to edit. Under the check titled "symptom, not investigation", such a prompt measures whether the model can read a hint rather than find one. Claude suggests giving only what a user would plausibly report and letting the agent fetch the rest.

*Finding 2.* The eval is single-turn question answering. That interaction shape does not match the product, so it will not capture gains or regressions that only appear in long multi-turn or agentic settings. The mismatch also runs the other way: had the team wanted to isolate single-step reasoning quality, an agentic eval would not have done it.

*Finding 3.* Every escalation task expects the agent to escalate, so an agent that always escalates would score perfectly. Both-directions coverage requires cases where the agent should not escalate, because one-sided evals produce one-sided optimisation. Search, refusals and tool use get the same check.

*Finding 4.* Several golden answers, meaning the expected answers in the key, cite library versions. These are live facts, as are prices, dates, API responses and current events. Claude checks when the answers were last verified, because correct answers drift and a model giving the currently correct answer is marked wrong against a stale key.